Years ago, someone at a sheet-music publisher named a database login `agents:prod`, and the connection string lists three hosts with two ports. The developer now upgrading the firm's self-hosted Claude Managed Agents deployment is checking each string in the database settings beforehand, and both details would stop the new server from starting.

These rules hold whichever release the upgrade starts from:

* **Host:** It must be named in the string, in the string's PostgreSQL service file, or in `PGHOST`.
* **Ports:** The string gives either a single port or one port for each host.
* **Username:** It can't contain `:`.

The developer therefore moves to a username without the colon and supplies three ports for the three hosts, or a single port if they share it. The edits go into the new release's files while the old release is still running.